**Q: We ship a new tool list tomorrow, and live sessions already carry compaction summaries. How bad is swapping `tools` under them?**

The damage is limited to one thing. After a conversation adopts (starts sending) a `compaction` block from the Claude API's on-demand compaction, beta `compact-2026-09-04`, changing `tools` or `system` can invalidate the thinking in the turns kept after the block. It has no other effect, and the block remains accepted. A `defer_loading: true` tool that nothing has referenced is exempt.

To lose no thinking, use two steps. First compact the whole conversation under the old `system` and `tools`, starting the request with the current block and keeping no turns. Then send the new tool list on the next request, with only the newest block in first position.